Input hygiene's ceiling on a Claude API workload is expressed as a share of input spend. The share covers three kinds of content: reference material, tool schemas and oversized media. Only the portion that could be removed from requests or deferred is counted. Content in those categories that has to stay in the request does not contribute. The figure is an upper bound used for ranking input hygiene against other cost levers such as prompt caching and batch processing.